**Our marketplace repository is private: which check works?**

A team whose plugin marketplace sits in a private repository, or on a Git host other than GitHub, cannot have it checked by URL. The Claude Enterprise Plugins API reads repository URLs without signing in and accepts only public github.com repositories, so a private one comes back as not found, and a report can carry `marketplace_repo_sign_in_required` to signal that GitHub wants a sign-in. That URL-based check is `validate_repository`. The way around it is uploading a `.zip` of the marketplace directory to `POST /v1/organizations/plugin_marketplaces/validate_archive`.